Feature requests at Amara's company start as chat threads, turn into slide decks, and take weeks of meetings to become a design document. By then nobody remembers the original reason for the work. As engineering lead, she wants one short, tracked statement of the goal and a much quicker route to a spec.

The AI-native SDLC playbook, a Claude Academy course on bringing Claude into the software development lifecycle (SDLC), uses a file called intent.md for this. It is a short version-controlled file that states what is wanted, why it is wanted, and under which constraints. In one working session with Claude, that file becomes a requirements and design spec. Amara would write those three things in intent.md, keep the file under version control, and work through it with Claude. The course targets organizations already using Claude Code.